The `/commercial-legal:cold-start-interview` command in Anthropic's commercial-legal plugin (claude-for-legal repository) runs the setup interview that writes the team's practice profile. It accepts flags for later use:

```
/commercial-legal:cold-start-interview --check-integrations
/commercial-legal:cold-start-interview --redo
/commercial-legal:cold-start-interview --side sales
/commercial-legal:cold-start-interview --side purchasing
```

The first re-checks the status of integrations. The second re-runs the interview. The last two build the sales-side or purchasing-side playbook of contract positions when that side has not been configured yet.